**How to inspect an environment's work and stop an item with the Claude API**

This procedure uses three endpoints of the Claude API's beta Environments API to look at the work in one environment and then shut down one work item. Replace `{environment_id}` with the ID of the environment and `{work_id}` with the ID of the work item.

**Step 1: Check the queue.** Get Queue Statistics returns statistics about the work queue for an environment. It is a GET request whose path ends in `/work/stats`, and it needs only the environment's ID.

```
GET /v1/environments/{environment_id}/work/stats
```

**Step 2: List the items.** To see the work items in the environment, call List Work Items. Its path is the same as in the first step with `/stats` removed, and the method is still GET.

```
GET /v1/environments/{environment_id}/work
```

**Step 3: Stop the item.** Stop Work acts on one work item, so its path names both the environment and the item before the final `/stop` segment. The method changes to POST. The call stops the work item, initiating graceful or forced shutdown.

```
POST /v1/environments/{environment_id}/work/{work_id}/stop
```

The first two steps answer different questions. Get Queue Statistics describes the environment's work queue through statistics, while List Work Items lists the items themselves. Only the third step, the POST to `/stop`, shuts down a work item.